Hannah, a developer at a community theatre, already knows the ordinary call for putting a rehearsal on a Zoom calendar. She is now bringing over entries from an older schedule and asks whether Zoom offers any other route for getting them onto the calendar.

The Zoom Calendar API has two further ways to add events besides `Insertevent`, the standard POST to `/calendars/{calId}/events`. The Calendar reference in the Zoom plugin for Claude (repository anthropics/knowledge-work-plugins) lists both as POST requests under the calendar's events path:

```
POST /calendars/{calId}/events/import      Importevent
POST /calendars/{calId}/events/quickAdd    Quickaddevent
```

`Importevent` imports an event to the specified calendar, and `Quickaddevent` quick-adds an event to it. In each path, `calId` identifies the target calendar. Because scope names are defined per operation, Hannah checks the Zoom API Hub page for each of the two operations before she implements either.